The fair-screening reference of the hiring-screener skill, in Anthropic's small-business plugin, gives a legal reason for scoring applicants only against the rubric, meaning the job post's stated skills, experience and requirements. It says that screening decisions which turn on age, sex, race, national origin, disability, religion or several state-protected characteristics are unlawful. It adds that a small-business owner without an HR department is "exactly the person most exposed and least equipped to defend it."